**Code review: retry logic in a plugin upload job**

The job under review uploads builds through the Claude Platform Plugins API with an SDK client at default settings. Its logic, in pseudocode:

```text
key scopes: write:plugins
call Create a version
if the response is 429:
    wait for retry-after
    call Create a version again
```

**Comment 1: the `429` branch can duplicate a version.** A `429` on one request means nothing was stored, but an SDK call is not always one request. By default the SDK retries failures, sending the upload as many as three times, and the job sees just the last answer. An earlier attempt might have stored the files. With retries on, a final `429` or a `409` lacking an `error_code` requires a check for a stored upload before any resend.

**Comment 2: turn retries off on the uploading client.** A retry count of `0` gives one request per call. The setting is `max_retries`, spelled differently in these SDK languages:

| Language | Setting |
| --- | --- |
| TypeScript, PHP | `maxRetries` |
| Java | `.maxRetries()` |
| C# | `MaxRetries` |
| Go | `option.WithMaxRetries()` |

Moving the job to the `ant` CLI would not solve this. It also retries by default, and none of its options disables retries.

**Comment 3: an idempotency header is not a way out.** `Idempotency-Key` is accepted by no Plugins API endpoint. Cleanup is not possible either, because a single version cannot be deleted.

**Comment 4: add a read scope.** Finding out whether an upload was stored takes reads, such as listing the plugin's versions and comparing them with the `latest_version_id` recorded before the upload. The key needs a read scope alongside `write:plugins`.